**A Zoom SDK Upgrade in Sequence: From Scoping to Delivery**

The partner-built Zoom plugin in the anthropics/knowledge-work-plugins repository includes an SDK Upgrade Workflow with eight ordered steps. Following them in time shows where the detailed per-stage work sits.

**Steps 1 to 4: preparation.** The developer scopes the upgrade lane (one product on one platform), locates that lane's RSS feed, builds a ledger of releases, and plans the hops, which are the stages that carry the integration from version to version.

**Step 5: extract required actions per hop.** Every action that a hop demands is classified under one of six headings: auth/token contract changes, API renames/signature changes, initialization/lifecycle changes, event payload/callback changes, build/dependency/runtime requirements, and feature removals/deprecations.

**Step 6: apply compatibility guards.** Three guards are named. Renamed or deprecated calls are wrapped behind adapters. Temporary compatibility mappings are kept for payload changes. Feature flags are added for behavior toggles when needed.

**Step 7: validate each hop before continuing.** At a minimum, testing covers SDK initialization and authentication, the flow for joining, starting or entering a session, and cleanup, leave and disconnect behavior. Core audio, video and share flows are tested if they apply, along with the critical product-specific features that the customer depends on. An unstable hop holds the process in place, since the workflow says not to skip to the next hop in that state.

**Step 8: produce the final upgrade package.** The sequence ends with the delivery of this package.